**Q: I assumed Claude Code's cloud option was only for when my laptop has to shut down. My desktop is always on, so is there any reason for me to use it?**

There are two other reasons. A Claude Code cloud session, which runs in a cloud VM from a fresh clone of your repository, also fits when you want several tasks going at once, since you can run multiple tasks in parallel. The second case is a repository you haven't cloned, because a cloud session needs no local setup.

It does depend on GitHub, which is required for repository cloning in Anthropic-hosted environments and for creating pull requests. Cloud sessions are open to Pro, Max, Ultra, and Team plans, plus Enterprise users with premium seats or Chat + Claude Code seats.